**Caching is on, yet much of the input is billed uncached**

Switching caching on does not prove it is working. Across a full day of real traffic, the median Claude agent loop got 84% of its input from the cache, and the best tenth, whether coding agents or not, got at least 94%. A well-built loop far into a task pays full price for under 1% of input. If your own figure falls below roughly 80%, search for whatever is breaking the prompt cache.